**My app and a shared library sit in separate folders. Can Claude Code work with both, and can I make that stick between sessions?**

Yes to both. Claude Code starts with access to the directory you launched it in, and there are three ways to add others, depending on when you need them:

- At startup, pass the CLI argument `--add-dir <path>`.
- In a session that's already running, use the `/add-dir` command.
- For a lasting setup, list the folder under `additionalDirectories` in a settings file.

For example, to bring in the library at launch:

```
claude --add-dir ../shared-lib
```

Since you want it to carry over between sessions, the `additionalDirectories` setting is the one that fits, as it's the persistent option of the three.